**How the session tool runner executes custom tools in Claude Managed Agents**

In Claude Managed Agents, a custom tool is one that your application executes rather than Anthropic. The session emits an `agent.custom_tool_use` event, and your side answers with a `user.custom_tool_result`. The Python, TypeScript and Go SDKs include a session tool runner that performs these calls for you.

Handing execution to the runner does not hand over permission decisions. Each call carries an `evaluated_permission`, and when that value is `ask`, your application's own event loop has to allow or deny it. The `auto` permission policy can produce `ask` as well, so a tool set to `auto` still needs that decision path.

The runner should know about every custom tool this client is responsible for answering. One thing must stay out of its list on a cloud environment: the agent toolset, meaning the prebuilt tools such as `bash`, `read` and `write`. Those belong in the session's sandbox, and if the runner were given them, the sandbox's commands would execute on your machine too.

Two execution limits shape what the runner can serve. A single call is allowed 325 seconds, a figure that Go developers can change with `ToolTimeout`. Calls are also processed one at a time. When a session uses async tools or subagents, and your tools are able to overlap, raise `max_concurrent_calls` so they are not held to a single call at once.